One setting in the app creation dialog of the Claude Console determines whether a product can charge Claude usage to its customers. A developer registering an OAuth app for Linked billing, currently a beta feature, should look under **What the app can do** and confirm that **Bill and link to organizations** is selected before continuing. That selection attaches the scope that permits customer billing, and the scope's identifier is `billing:attribution`.